The choice of what to do after a batch document review is left to the lawyer, who picks from a set of options tailored to the table just produced. Five default branches serve as the starting point without locking anything in: draft the X, escalate, get more facts, watch and wait, or something else. This next-steps decision tree is how the `/tabular-review` skill closes, in the corporate-legal plugin published at anthropics/claude-for-legal on GitHub.